The file `quality-criteria.md` is a reference document of the claude-md-improver skill, which belongs to the CLAUDE.md Management plugin in `plugins/claude-md-management` of the anthropics/claude-plugins-official GitHub repository. It defines a rubric for scoring CLAUDE.md files, the files that hold a project's memory. Six criteria make up the rubric: Commands/Workflows (20 points), Architecture Clarity (20), Non-Obvious Patterns (15), Conciseness (15), Currency (15) and Actionability (15). Together they add up to 100 points.